**How close does my request have to be to the previous one for Claude's prompt cache to hit? Is "basically the same" enough?**

It has to be exact. Prompt caching on the Claude Messages API hashes the request prefix in a fixed order: `tools` first, `system` second and `messages` last. A hit happens only when that prefix matches a recent request byte for byte up to the cache breakpoint, the point where the cached portion ends.

The order tells you what an edit costs. Changing `tools` invalidates the cache for the entire conversation, since it leads the prefix. Changing the top-level `system` field misses the cache for the system prompt and for each cached message behind it.